After moving a `.claude/` setup into a Claude Code plugin called `my-plugin`, skills and subagents answer to names that carry the plugin name as a prefix. Confirm a skill by typing `/my-plugin:deploy` where you used to type `/deploy`, and confirm a subagent by asking Claude for `my-plugin:reviewer` in place of `reviewer`. For hooks, cause the event each one matches. All of these checks happen in a session that has the plugin loaded without an install, which you open with:

```bash
claude --plugin-dir ./my-plugin
```